A hobbyist tests a home automation service on her own laptop, where Claude Code signs in to it without trouble over an unencrypted address. Once she moves the service to a spare machine at `http://192.168.1.50:8123`, sign-in fails.

The service is an MCP server using OAuth, and the token endpoint is the address where Claude Code requests the server's token. On the v2 MCP runtime, Claude Code by default sends that request only to a token endpoint served over HTTPS or at one of these addresses:

* `localhost`
* `*.localhost` (refused before v2.1.348)
* `127.0.0.1`
* `::1`

For an `http://` endpoint at any other address, Claude Code stops before sending the request and reports "Refusing to send credentials to non-https token endpoint". Her laptop setup used `localhost`, which is exempt, while the spare machine's address is not. Serving the token endpoint over HTTPS resolves it.